Integration Considerations, section 8 of the Corporate Development (Corp Dev) template in the S&P Global plugin's tear-sheet skill, covers four themes about an acquisition target. Key risks include customer concentration, key-person dependency and technology debt indicators. Integration complexity looks at geography, where multi-country is harder, along with employee count and number of products. Synergy signals are shared customers, complementary products and overlapping technology vendors. Open questions are the items a corp dev team would need to diligence before making a bid.